`AddTools(tool)` and `RemoveTools(tool)` are methods of the beta tool runner in the Claude API Go SDK, the helper that runs the tool use loop automatically. They change the set of tools available to Claude in the middle of a run: the first adds a tool and the second takes one away. Both depend on a beta, so `anthropic.AnthropicBetaInlineTools2026_09_15` must be placed in `Betas`.